For a flash-card generator, a developer wants Claude Haiku 5.5 to write cards with no reasoning step first. He takes the existing settings object, edits the one word that names the mode, and leaves the neighboring options where they were. The request is refused.

On the Claude API, turning thinking off calls for a `thinking` object that holds `type` and nothing more. That applies to both off values, `"disabled"` and `"between_tools"`. Sending `display`, `budget_tokens`, or `block_binding` beside either one produces a 400 `invalid_request_error`.

The developer should replace the whole object. Claude Haiku 5.5 and Claude Opus 5 take this form:

```json
{"type": "disabled"}
```

Claude Sonnet 5.5 takes this one, and it is the only model that accepts it:

```json
{"type": "between_tools"}
```

On all three models, effort must also be `high` or lower while thinking is off.